**Q: Is `CLAUDE_PROJECT_DIR` a hooks-only thing? I'm writing a local MCP server for Claude Code and would like to know the project folder.**

It isn't limited to hooks. Claude Code also sets the `CLAUDE_PROJECT_DIR` variable in the environment of stdio MCP servers and of plugin LSP servers. If your MCP server is a stdio server, it can read the variable from its environment.

The value is the directory the Claude Code session started in, which is the worktree when the session was launched with the `--worktree` flag. Hooks use the same name as a path placeholder, written `${CLAUDE_PROJECT_DIR}`, to reference scripts regardless of the working directory at the time they run.